`/ip-legal:portfolio --report`, from the ip-legal plugin in Anthropic's claude-for-legal repository, has dedicated groups for agent-managed and unknown assets. An agent-managed asset is listed with its local agent and an instruction to confirm directly; if no local agent is recorded, the entry says to add one with `--update`. An unknown asset is listed with the missing field that prevents a deadline from being computed, along with a direction to confirm with the IP management system, USPTO TSDR or the relevant registry before relying on the report.